`claude mcp list` is the check to run after importing Model Context Protocol (MCP) servers from Claude Desktop into Claude Code: it lets you confirm that the servers you selected arrived. The import itself accepts `--scope user`, a flag that writes the imported servers to your user configuration.

```bash
claude mcp add-from-claude-desktop --scope user
claude mcp list
```

Importing from Claude Desktop is available only on macOS and Windows Subsystem for Linux (WSL).